# Troubleshooting: did SEP-2149 invalidate older MCP groups?

**Symptom.** A contributor reads about the governance of Model Context Protocol (MCP) groups and concludes that a Working Group or Interest Group formed before the rules existed had lost its standing. Working Groups produce deliverables such as SEPs and code, and Interest Groups gather problems and requirements through discussion. The rules came from SEP-2149, a Process SEP created on 2025-01-15 that is now Final.

**Did the group have to apply again?** No. Any group that existed at the time of acceptance was recognized as valid without going through the Section 1.9 formation process.

**Did it have to stop working or switch procedures at once?** No. SEP-2149 set a transition period, and existing groups continued under the processes they already had for its duration.

**Was the recognition unconditional?** It came with an obligation. Each existing group had 8 weeks from the SEP's acceptance to create a charter, the document describing its mission, scope, leadership and work, in the form of the template in Part 2 of the SEP. The clock started at acceptance, not at the creation date.

**What if the 8 weeks passed with no charter?** The group would be considered inactive and subject to retirement. This applied to Interest Groups as well as Working Groups, even though Interest Groups have lighter requirements in other respects.

**Where are the rules published?** The reference implementation put the governance rules (Part 1) in `docs/community/working-interest-groups.mdx`, which appears as the Working and Interest Groups page on modelcontextprotocol.io. SEP-2149 itself is a historical record of the accepted design and does not show changes made after finalization.